When the goal is vertical Shorts, Reels or TikToks with the best moments of a long video picked out, the VideoDB plugin in the Claude marketplace offers `/shorts`, which lets the user say how many, how long and what kind of moments. When the goal is a clip of a `mm:ss-mm:ss` range or a highlight reel, the plugin's command is `/clip`. Their usage lines are:

```
/videodb:shorts <YouTube link, URL or m- id> [how many, how long, what kind of moments]
/videodb:clip <YouTube link, URL or m- id> <mm:ss-mm:ss | "highlights of ...">
```